**How to measure a file's Claude token change since the last commit**

Suppose you have edited `CLAUDE.md` and want to know how many tokens the edit added or removed for `claude-opus-5-6`. The Claude API's `count_tokens` endpoint is stateless: it keeps no memory of earlier requests and cannot compare a new text with one you sent before. The method is to count the two versions in separate calls and subtract one result from the other.

1. Define a `count(text)` function with the Anthropic Python SDK that sends the text as a user message and returns the `input_tokens` field, which holds the count.
2. Fetch the committed version with `git show HEAD:CLAUDE.md`. `HEAD` is git's name for the commit currently checked out.
3. Read the working copy from disk.
4. Subtract the old count from the new count.

```python
from anthropic import Anthropic
import subprocess

client = Anthropic()
def count(text: str) -> int:
    return client.messages.count_tokens(
        model="claude-opus-5-6",
        messages=[{"role": "user", "content": text}],
    ).input_tokens

before = subprocess.check_output(["git", "show", "HEAD:CLAUDE.md"], text=True)
after = open("CLAUDE.md").read()
print(count(after) - count(before))
```

The `text=True` argument makes `subprocess.check_output` return a string, which `count` expects. A positive result means that the edited file has more tokens than the committed one, and a negative result means that it has fewer.